A small team is building a meeting-notes assistant that should file action items in a project tracker. The tracker's vendor already hosts an MCP server, a remote service exposing tools such as creating a task. One engineer has started writing a middle layer to connect to that server and relay calls between it and Claude.

That middle layer is an MCP client, and the MCP connector on Claude Platform makes it unnecessary. The MCP connector links Claude to remote MCP servers so that Claude can call their tools, without the developer running an MCP client of their own.

The team uses the connector to attach Claude to the vendor's remote server and drops the relay project. This differs from custom tools, where Claude asks for a call and the developer's code runs it and returns the result.